**Q: I maintain a wrapper library for the Claude API, and its users run in many different organizations. Can it always send `strict` and `output_config.format` to Fable and Mythos models?**

Not unconditionally. Claude Fable 5, 5.1 and 5.2 and Claude Mythos 5, 5.1 and 5.2 all support structured outputs, which covers strict tool use (`strict: true`) and JSON outputs (`output_config.format`). In a CMEK organization, however, both features are unavailable for the Fable and Mythos models.

Give your library a second path for that combination. When the organization is a CMEK one and the model is a Claude Fable or Claude Mythos model, leave out `strict` and `output_config.format`, then validate Claude's output in code.